Priya coordinates volunteers for a food bank. She and a co-editor maintain a shift planner that Claude built, and Priya keeps a desktop version on her laptop. After her colleague added a column, she wondered whether she had to set up her copy again, and whether it would open on a train with no connection.

An artifact installed as an app through Claude Desktop (a beta feature) is still the same artifact, shown in a window of its own. When Priya or another editor changes the artifact, the app changes too, so the new column shows up there. Opening the app requires being online and signed in to Claude Desktop, which rules out the offline train ride.

The app can use Claude and her connectors the same way the artifact does. Building the app, and any requests it makes to Claude, count toward her plan's usage limits.